**Q: I'm writing a runbook for our Claude Enterprise MCP tunnel. Does the expiry section change depending on how we handled certificates at install time?**

It does, except for the connect token. Under every certificate option, that token's date is on the tunnel's page in claude.ai, and you replace the token before then. The server certificate and certificate authority (CA) vary:

- **Setup token:** The server certificate's date is in your install, so check that renewal runs. The CA's date is on the tunnel's page, and you replace the CA that setup created.
- **Your own CA:** The server certificate is handled the same way. The CA's date is on the tunnel's page, and you replace it more than 90 days early.
- **Your own server certificate:** You set both dates, renew the certificate and replace its CA.